A language-tutoring app holds practice chats that run for dozens of turns. After upgrading from Claude Haiku 4.5 to Claude Haiku 5.5, the developer budgeted for the new tokenizer, which counts the same text as approximately 30 percent more tokens. Input token counts in long sessions still came in above the forecast.

The extra tokens come from `thinking` blocks, the parts of a response that hold the model's reasoning. Claude Haiku 4.5 kept only the latest turn's blocks in context. Claude Haiku 5.5 keeps the blocks from every earlier assistant turn, and they count as input tokens. Multi-turn conversations therefore carry more input than the tokenizer change accounts for. To cut this down, the developer can use thinking block clearing, the Claude API feature that removes older thinking blocks from context.